**Questions and answers: choosing the Code with Claude session "Do agents dream of data models"**

*Whom does the session suit?*
People who are building dreaming systems are the audience that its description points to. The listing on claude.com presents the session as extremely practical for that work.

*Does it cover only successes?*
Missteps are part of the content. The description's sentence on practicality ends with the phrase "including missteps," so the listing promises some coverage of errors in building dreaming systems.

*Which company's system is the subject?*
The subject is Hex's dreaming infrastructure. "Dreaming" here labels the Hex system that, as the session description tells it, takes the interactions that end users have with agents and converts them into data context.

*What kind of context results, and who checks it?*
The description says that the data context is trusted and governed, and that the data team validates it. End users' agent interactions supply the starting material, and validation of the result is the data team's role.

*Where does the title come from?*
It is read from the session's page address on claude.com, which sits under the Code with Claude session path and ends in `sf-ext-do-agents-dream-of-data-models`.